**Q: Our team has its own conventions for commits and pull requests. Can I stop Claude Code from including its default git guidance?**

Yes, Claude Code 2.1.69 added a way to do that. Claude Code places built-in commit and PR (pull request) workflow instructions in Claude's system prompt, and that release introduced two controls for removing them. One is a setting named `includeGitInstructions`. The other is an environment variable named `CLAUDE_CODE_DISABLE_GIT_INSTRUCTIONS`. Both serve the same purpose, which is taking the built-in commit and PR workflow instructions out of the system prompt.